Archie is the single general-purpose agent that OffDeal, an AI-native investment bank, built on the Claude Agent SDK. It replaced more than 12 independent agentic workflows, and OffDeal consolidated nearly all of its AI workloads into it. According to Anthropic's case study, Archie is connected to more than 20 data sources and handles work across every phase of a deal.